**`ToolInputSchemas` in the TypeScript Agent SDK**

`ToolInputSchemas` is a union type that gathers the input types of built-in Claude Code tools. The TypeScript Agent SDK exports it from the `@anthropic-ai/claude-agent-sdk/sdk-tools` entry point so that applications can interact with tools in a type-safe way. Among its members are `AgentInput`, `AskUserQuestionInput`, `BashInput` and `MonitorInput`; the file types `FileEditInput`, `FileReadInput` and `FileWriteInput`; the search types `GlobInput` and `GrepInput`; and `NotebookEditInput`, `WebFetchInput`, `WebSearchInput` and `TodoWriteInput`. The union has further members beyond these.

```typescript
import type { ToolInputSchemas } from "@anthropic-ai/claude-agent-sdk/sdk-tools";
```